Someone looking for interview guides, research methods or analysis frameworks while working with Anthropic's Design plugin is sent to a skill called user-research. That pointer comes from the plugin's research-synthesis skill in anthropics/knowledge-work-plugins, which takes research data such as transcripts and survey results and turns it into themes, insights and recommendations, and which names user-research as the place for those three topics.